To find the exact schema, the field definitions, the discovery mechanics or the complete security analysis for MCP Server Cards, the pre-connection metadata documents for Model Context Protocol servers, a developer has to look beyond the proposal text. SEP-2127 (created 2026-01-21) serves as the charter and names the Working Group and maintainers, while the normative wire format lives on GitHub in the repository `modelcontextprotocol/experimental-ext-server-card`.